**What the Primary Owner can do after Claude Console setup**

The Primary Owner is the person who signed up to create a Claude Console organization. After setup, the Primary Owner can invite members and assign roles, such as Admin, Billing, and Developer, on the Members page (platform.claude.com/settings/members). The Primary Owner can also add a payment method on the Billing page (platform.claude.com/settings/billing).